**Same refresh token, after a pause**

Most ambiguous refresh failures in Linked billing make resending a customer's refresh token dangerous, but one status code simply asks for patience. When `auth.claude.com` answers `429`, no token has been revoked, so the stored refresh token can go out a second time once you have waited. Treat the `retry-after` value as the shortest acceptable delay. Some `429` responses omit that header, and in that case your app supplies its own backoff. Linked billing is part of the Claude Platform OAuth beta, where behavior can change.